**Q: I'm itching to start writing prompts so Claude can sort our support tickets. Can't I just build the classifier and worry about measuring it afterwards?**

The Claude Cookbook guide "Classification with Claude" (May 19, 2024) does it the other way around: it sets up an evaluation framework before it builds any classifier. Having that in place lets you compare different classification approaches empirically, on the same 68 test tickets.

The framework consists of two Python functions. `evaluate(X, y, classifier, batch_size)` runs a classifier over all test examples and calculates accuracy metrics, and `plot_confusion_matrix(cm, labels)` draws a confusion matrix, a grid of true labels against predicted labels. Together they report more than overall accuracy. They also show which of the 10 insurance ticket categories are challenging, such as two categories that get mistaken for each other.